**Q: What should I put in a Kling 3 Pro prompt on QuickDesign if I don't want captions or background music?**

Add two short lines to the prompt, as the QuickDesign skill for `@quickdesign/cli` advises:

```
No music score.
No subtitles.
```

The skill says Kling 3 Pro's subtitle and music defaults are less aggressive than Seedance's, where the model it compares against is Seedance 2.0 R2V. Less aggressive is a relative claim, and the skill still recommends including both lines "to be safe". It lists this among its gotchas for Kling 3 Pro, alongside the model's lack of `audio_urls` voice continuity and its lack of `@Image1` reference grammar.